Reading a refusal's fields without a type check is no longer correct for code written against the beta types of the Anthropic TypeScript SDK at version 1.25.0. Released on 2026-12-22, that version turned the beta `stop_details` field into a union and listed `schema_enforcement_failed` among its types. An application upgrading to it should first find out which type of `stop_details` it received, and access refusal fields only when the type is a refusal.